**No in-vault workaround for SSO-restricted Sentry orgs**

When an SSO-restricted Sentry organization rejects a user's OAuth token, the expected fix is an org auth token or an internal integration token. A Claude Managed Agents vault offers no way to use either, so the Sentry triage quickstart's README points to a `sentry-cli` alternative in its "Known limitations" part. The obstacle is the header: `mcp.sentry.dev` takes those tokens solely as `Authorization: Sentry-Bearer <token>`. That form is beyond any org's control, and the vault is unable to produce the `Sentry-Bearer` scheme.